An architecture firm gives its staff Claude through the company's organization. Marco, the office administrator, learns that one designer signed up for Claude separately at home and linked her work email and files to that account. His stopgap is a reminder in the staff newsletter asking people not to do this.

A setting handles it directly. Linking work Outlook, SharePoint, OneDrive, and Teams data to Claude happens through the Microsoft 365 connector, which is available on all Claude plans: Free, Pro, Max, Ultra, Team, and Enterprise. A Claude account outside the firm's organization can therefore offer the connector too.

To stop members from connecting a work Microsoft 365 account to a Claude account outside the organization, Marco turns on "Restrict verified-domain connectors to your enterprise." The setting replaces the newsletter reminder with an actual block.